Where an organization's settings, server-managed settings among them, must be loaded before a Claude Code session begins, a failed load holds the session back from starting. The user sees a message that names the organization and the cause, for example "Claude Code couldn't reach Anthropic to load your organization's settings (could not connect). <Organization name> requires them before a session can start." This is the error called "Claude Code couldn't load your organization's settings".